**Hi! I have heaps of worked examples for my Agent Skill, plus a big data file and the full docs for our API. Should I leave most of it out to protect the context window?**

You can bundle all of it. Reference files, data and documentation in a Skill don't consume context tokens until Claude actually reads them, so large files carry no context penalty while they sit on the filesystem. Complete API docs, extensive examples and large datasets are all reasonable things to include.

The condition is "until read": once Claude opens a file, its contents do use tokens. Keep the bulky material in separate files that `SKILL.md`, the Skill's main instruction file, points to. `SKILL.md` itself should stay concise.